**How many tokens will a 40-page report take?**

Start with the words: at a typical 1,500 to 3,000 tokens per page, with denser pages nearer the top, forty pages give roughly 60,000 to 120,000 text tokens. Then add the pictures, because the Claude API also converts every PDF page into an image costing no more than 1,568 visual tokens, or at most 62,720 for this report. These figures give a planning range. For an estimate based on the actual document, use the Claude API's token counting feature.